**Routing each turn to a different model**

*I've built routers before: cheap model for simple turns, strong model for hard ones, all in one conversation. Any catch on the Claude API when I rely on prompt caching for speed?*

There is. The prompt cache can restart when the model changes between calls, and the same goes for a change to the tool definitions or to a request setting. After a restart the prefix has to be processed again, so that call loses the drop in time to first token that a cache read provides. A latency-sensitive application should hold its configuration steady for the length of a conversation. Pick the model, tools and settings up front, and make edits to `tools` or `system` between conversations.